Catalyst is the AI agent inside Serval, the service management platform listed on Claude Marketplace, and it is powered by Claude. According to Serval's listing, an admin describes the automation they need in plain language, and Catalyst drafts a code-based workflow from that description. The draft does not end with Catalyst: the admin reviews it and then publishes it.